**I've been handed pilot grades for our Claude email drafter. What kinds of disagreement am I hunting for?**

Three. Look for a case you would have scored differently, for something you care about that the grader isn't measuring, and for something it penalizes that you don't actually mind. A drafter might, for instance, get no credit for a tone you value, or lose points for a sign-off you're happy with.

The bar is strict: if you would have scored even one case differently, the rubric isn't ready. It gets revised, a fresh batch is graded and shown to you, and that loop repeats until your judgment and the grader's line up. The final version then needs your explicit yes.